**Q: When does an `[UNCERTAIN]` flag come off a waiver call in the privilege-log-review skill?**

Only when counsel confirms. The privilege-log-review skill in the litigation-legal plugin of Anthropic's claude-for-legal repository instructs Claude to leave `[UNCERTAIN]` flags on waiver calls until that happens. It pairs this with a check that comes before any production recommendation: Claude is told to confirm the forum's waiver doctrine for each privilege claimed before recommending that anything be produced. The check is made privilege by privilege because the skill treats attorney-client privilege waiver as often broad and work-product waiver as narrower.